Your log shows a recovery for a customer-managed encryption key that was never reported as failing. With Claude API organization webhooks (beta), a missed event can explain that, just as it can explain back-to-back failures. The timestamps won't tell you when the key actually changed state either, because each records Anthropic's first send attempt, sometimes with fractional seconds. Write handlers for `external_key.failed` and `external_key.recovered` to accept these sequences, and read `created_at` as a send time.